**Diagnosing a server tool that has not run yet**

A `server_tool_use` or `mcp_tool_use` block lacking a result block signals that a server tool on the Claude API is still pending. The next request can block it from executing, and diagnosis follows a fixed order. First read the error text to see whether the tool is no longer defined. If not, check whether the prior `stop_reason` was `tool_use`, and only then whether it was `pause_turn`. The error that starts this check includes `was found without a corresponding ... block`, with variable text at the dots.